A small publisher acquires a backlist that mixes recent titles with a few books from the 1950s, and its contracts manager asks which ones need renewal dates on the calendar. According to the portfolio skill in Anthropic's claude-for-legal ip-legal plugin, US copyright needs no maintenance for works created in 1978 or later. Works from before 1978 may have had renewal obligations. When an asset pre-dates 1964, the skill's instruction is to flag it for attorney review, and it notes that such assets are rarely in scope for modern portfolios. So the recent titles carry no maintenance deadline, while the 1950s books go to a lawyer. The skill cautions that its rules reflect publicly available requirements as of its build date.